**I'm clearing out a pile of old spend limit increase requests with the Claude API, and I'd rather not fill everyone's inbox. Will people be told when I reject theirs?**

Yes, by default. When you deny a request through the Claude API's Deny Spend Limit Increase Request endpoint, Anthropic emails the requester. To skip that email, set `suppress_notification` in the request body. It is an optional boolean and the only body parameter that the endpoint accepts.

```bash
curl https://api.anthropic.com/v1/organizations/spend_limit_increase_requests/$SPEND_LIMIT_INCREASE_REQUEST_ID/deny \
    -H 'Content-Type: application/json' \
    -H 'anthropic-version: 2026-10-21' \
    -H "Authorization: Bearer $ANTHROPIC_API_KEY" \
    -d '{"suppress_notification": true}'
```

Sending an empty body, `{}`, leaves the flag unset, so the requester receives the email. For your cleanup, include the flag on each call.